The finance lead at a research center needs to know how long a whole trial will run, while a study nurse needs to tell each volunteer how long they personally will be involved. These are separate figures, and the clinical-trial-protocol skill in Anthropic's anthropics/healthcare repository gives each its own row in the Synopsis, the protocol's summary table. Study Duration lists the enrollment period, the treatment/intervention period, the follow-up period and the total study duration, all in months. Participant Duration lists a screening period of "Up to X days", a treatment period and a follow-up period in weeks or months, and the total participation duration in months. The finance lead reads the first row and the nurse reads the second.